**When to turn `thread` back on after compaction**

After an unfinished async tool call at a compaction point has forced a conversation off its message thread, requests to the Claude Messages API keep omitting `thread` for a time. The signal to resume is a subsequent compaction point that carries a summary and has no call running. A new thread (beta `message-threads-2026-08-12`) then begins from only that item, leaving the earlier messages out. The item is a `compaction` block, and the rule covers conversations sending the `compact_20260112` edit.